If it is not yet clear whether a project belongs on the Zoom Meeting SDK or the Zoom Video SDK, the partner-built Zoom plugin for Claude has a preferred first stop, the `plan-zoom-product` skill. That advice comes from the plugin's background reference for fully custom video-session products that run on Zoom's infrastructure. The reference skill giving the advice is `build-zoom-video-sdk-app`, stored in Anthropic's knowledge-work-plugins GitHub repository.